**Who on our team can look up the real domain and ID for a Claude Enterprise MCP tunnel, and where? I only run the cluster.**

Ask someone with the Owner or Primary Owner role in your Claude Enterprise organization. That person opens claude.ai, goes to **Organization settings > Tunnels** (https://claude.ai/admin-settings/tunnels), and opens the page for the tunnel your install is supposed to use. The correct domain and ID are on that page. When you're correcting a wrong stored value, have the Owner read both values from the correct tunnel's page, then compare them with your configuration: `tunnel.domain` and `tunnel.id` in Helm values, or `TUNNEL_DOMAIN` and `TUNNEL_ID` in the first host's `.env` on Docker Compose.